**Claude Opus 4.5 came out in late November 2025, so it should know about things from that autumn, right?**

No. The release date and the model's knowledge are separate things. Claude Opus 4.5 was released on November 24, 2025, but its training data cutoff is August 2025, a few months earlier.

An even earlier date is the more useful one for planning. The reliable knowledge cutoff for Claude Opus 4.5 is May 2025, defined as the date through which the model's knowledge is most extensive and reliable. In order, the three dates are May 2025 (reliable knowledge), August 2025 (end of training data) and November 24, 2025 (release). Autumn 2025 falls after both cutoffs.